# Troubleshooting: unexpected `None` values from Python Agent SDK session functions

Session functions in the Python Agent SDK (`claude_agent_sdk`) use `None` in several defined situations. Match the symptom below to its cause.

### `get_session_info()` returned `None`

The session was not found. This synchronous function reads the metadata of a single session by UUID, without scanning the full project directory, and its return type is `SDKSessionInfo | None`. Confirm the ID you kept from the earlier run. If you passed `directory`, try omitting it so that all project directories are searched. Test the result before using it:

```python
from claude_agent_sdk import get_session_info

info = get_session_info("550e8400-e29b-41d4-a716-446655440000")
if info:
    print(f"{info.summary} (branch: {info.git_branch}, tag: {info.tag})")
```

### `file_size` is `None`

`SDKSessionInfo.file_size` reports the session file's size in bytes, and it is `None` for remote storage backends. On the same object, `created_at` is also allowed to be `None`, while `last_modified` is always an `int`. If dates derived from either land far in the future, check the unit: both are milliseconds since epoch.

### `parent_tool_use_id` is `None`

On a `SessionMessage` from `get_session_messages()`, this field is filled for subagent messages, where it holds the id of the `Agent` tool-use block that spawned the subagent. Main-session messages have `None`, and so do messages in older sessions.

### `parent_agent_id` is `None` on a subagent message

This field applies only to a nested subagent, meaning one whose parent is another subagent, and it holds that parent's agent id. A top-level subagent's messages carry `None`, as do main-session messages and older sessions. Check your version too, because `parent_agent_id` requires Python Agent SDK 0.2.140 or later.